A claude.ai connector that Claude Code fetches on its own is added to the MCP allowlist by URL, with a `serverUrl` entry. For connectors delivered by a cloud host to self-hosted sessions, a different, separately documented set of entries is needed instead. Naming the connector isn't the route because of a validation rule: in `allowedMcpServers`, the `serverName` key is restricted to letters, numbers, hyphens, and underscores, unlike in `deniedMcpServers`, where display names are accepted.